The canva-creator skill in Anthropic's small-business plugin treats asset generation for Canva Pro and Teams accounts as semi-manual. Claude creates the design shell and populates whatever the Canva API allows. The user then opens Canva, applies the brand-specific edits, and gives the design ID back to Claude so that the design can be exported.